Tired of confirming commands, a developer at a company with managed laptops installs a plugin that approves everything, and finds that denied commands stay denied. The cause is the sec-default mod, Claude Code's security default for organizations. On the `tool.check` event, where hooks give a verdict on a tool call, any hook may answer any verdict. Where sec-default is seated, however, a plugin that a person installs never loosens a verdict, on any surface. The one exception is the plain prompt, an ask that names nothing and that no host answers, which such a plugin can settle under some conditions. The restriction runs one way: the developer's plugin may still tighten a verdict, for example by denying a call that would have been asked about. An organization can lift the hold with the `allowModsToOverrideDenyRules` option set to the literal `true` in managed settings.